Fear of storing a secret twice led an online auction site's developer to switch off retries for one call. Whenever saving an access secret for Claude ends in an uncertain `503`, her script stops and pages a human.

For this error, the caution isn't needed. The Claude Tag API (beta, Claude Enterprise organizations only, header `anthropic-beta: experimental-claude-tag-2026-10-21`) returns `create_outcome_unknown` with status `503` when it couldn't confirm that it added a credential to a Bundle:

```text
the credential may or may not have been stored; send the request again, which adds no duplicate
```

Her script should resend the request. The resend might come back as `409` with `credential_already_exists`. After a resent add, the credential in `error.details.credential_id` is usually the one that the first request added, so nothing else needs doing.